# Porting guide: taking an end-customer ZDR layout from workspaces to Amazon Bedrock

Teams that already offer zero data retention (ZDR) to their customers ("end customers") on Claude Platform are used to drawing the boundary at a workspace. ZDR applies to a workspace there, as it does on Claude Platform on AWS and Claude Models on Google Cloud (Anthropic managed). For the Claude models the company's terms cover, eligible end customers' requests can go to one workspace with ZDR, while requests from customers who aren't eligible go to another with standard data retention.

Amazon Bedrock moves the boundary outward, to the AWS account.

| Question | Workspace platforms | Amazon Bedrock |
| --- | --- | --- |
| What does ZDR apply to? | A workspace | A whole AWS account |
| How is other traffic kept apart? | For example, a second workspace | An account without ZDR |

Setup on Bedrock is repeated for every AWS account that serves end customers. Two things may already be done. A company that accepted the version of the terms the Verification Portal shows doesn't accept them again. AWS might also have turned on ZDR for some accounts, and the Anthropic account team is the party to ask which ones.

Their answer sets the entry point:

1. **The account has ZDR.** No opt-in is required. Check which end customers are eligible, move everything else to an account without ZDR, and resume at "Check the models and set the retention mode".
2. **The account doesn't.** Start with "Request access in AWS". This holds even when the account was previously linked in the Verification Portal.